The plugin-settings skill, part of the plugin-dev plugin in anthropics/claude-plugins-official, says a Claude Code plugin command can create the plugin's settings file. Its sample setup command has five steps, ending with a restart reminder so that hooks recognize the changes:

```markdown
# Setup Command

Steps:
1. Ask user for configuration preferences
2. Create `.claude/my-plugin.local.md` with YAML frontmatter
3. Set appropriate values based on user input
4. Inform user that settings are saved
5. Remind user to restart Claude Code for hooks to recognize changes
```